Twelve branch teams at an auto parts distributor should get the same Anthropic-published add-on for Claude in Slack, and the developer would like to click through claude.ai once, not twelve times. He needs the plugin's ID, which the Plugins API doesn't list.

A before-and-after read with the Claude Tag API (beta, Claude Enterprise only) reveals it. He picks a Bundle, the object that loads plugins into Claude's Slack sessions, and it has to be one that should run this plugin. In the Python SDK:

```python
client = anthropic.Anthropic()
plugins = client.beta.organization.claude_tag.bundles.plugins

before = set(plugins.retrieve("capp_011CZkZjLP1cWxj5EtMmdgbq").plugin_ids)
input("Add the plugin to this Bundle in claude.ai, then press Enter")
after = set(plugins.retrieve("capp_011CZkZjLP1cWxj5EtMmdgbq").plugin_ids)
print(after - before)
```

The new ID is valid for other Bundles too, so his script can append it to a fresh read of each remaining branch's list.